Several approved rollup rules (rules that aggregate repetitive sub-transactions daily or monthly) can be created in TRES Finance with one batched call that reports on each rule separately. Every item in the returned `results` carries `rollupRuleId` plus `validationIssues`, whose fields are `blocking`, `type` and `message`. The input is a `[RollupRuleCreationRequest]!` list passed as `$rules`. In the TRES Finance plugin for Claude Code, the tres-rollup-rules skill sends this call with the `execute` tool of the TRES Finance MCP connector, and the mutation's name is `createSubTransactionRollupRules`:

```graphql
mutation CreateRollupRules($rules: [RollupRuleCreationRequest]!) {
  createSubTransactionRollupRules(rules: $rules) {
    results {
      rollupRuleId
      validationIssues { blocking type message }
    }
  }
}
```